A language-tutoring app has just moved a school from paying through one of its Claude organizations to paying through another. The school's administrator asks whether the spending limit that applied to the app before the move still holds, and the developer is about to answer yes.

The correct answer is no. In Linked billing, a feature of the Claude Platform OAuth beta, a customer's own spend caps are what stop their usage at a chosen amount. When you unlink a customer and link them again through a different Claude organization, the first organization's spend cap for your app doesn't carry over. The developer should tell the administrator that the old cap stayed with the first organization, and should look at the cap that applies to the other organization separately.